Two customers write to a shopping assistant on the same afternoon. One wants a winter coat and gives no size or budget. The other wants a place to stay near the coast and gives no dates. A tester needs to know whether the assistant should ask or search in each case.

The `search-discovery` skill of the shopping agent in Anthropic's `anthropics/commerce-agents` repository says to search by default. A missing budget, size or recipient only narrows the shortlist, so the agent searches for coats and asks about size or budget in its reply text. The agent asks first only when the search cannot be run without the missing fact, and the skill's own example is a stay with no dates. For the coastal stay, the agent asks that one question, the dates, before searching.